**Worked Example: Building the TAGS List in tres-erp-rule-suggestions**

Suppose Claude is running the tres-erp-rule-suggestions skill from the TRES Finance plugin for Claude Code and has reached the tags in the transaction profile. According to the skill, Tres Finance tags have two origins. Classification activities are system-assigned, with INTERNAL TRANSFER and STAKING REWARDS as examples. Custom activity labels are assigned by users.

The skill has Claude count both with a grouped query on `subTransaction`, the same form used throughout the profile. The first query counts classification activities:

```graphql
query {
  subTransaction(
    groupBy: ["tx.classification.activity"]
    aggregations: [{field: id, function: COUNT, alias: "count"}]
    aggregationLimit: 100
  ) {
    groupedAggregations { groupKey results { alias value } }
    aggregationPageInfo { hasNextPage totalCount }
  }
}
```

The second is identical except for `groupBy: ["tx.customActivityLabel.labelValue"]`. The `aggregationPageInfo` line also appears in the skill's asset-class and wallet-by-asset-class queries.

The two result sets are then merged. The skill says both kinds are equivalent for the rule engine's `tags` filters, and that a custom label overrides the classification where both exist. Claude is told to present one merged "TAGS" section and never to show classification activities separately, because they are tags. With `N` and `X` as placeholders and `TAG_NAME` standing in for a user's label, the result looks like this:

```
TAGS (N unique):
  INTERNAL TRANSFER: X txs
  STAKING REWARDS: X txs
  TAG_NAME: X txs
```

This block is the second of six sections in `transaction_profile.txt`. WALLETS precedes it, and ASSET CLASSES (verified), ASSET CLASSES (unverified), FINANCIAL ACTIONS, and WALLET x ASSET CLASS follow. All six list transaction counts.